The `strategic-brief` slash command in Anthropic's claude-cookbooks chief of staff agent, a Claude Agent SDK example, ends its outline with two sections. Strategic Recommendation gives a recommended action plan, success metrics, timeline and milestones, and risk mitigation strategies. Alternative Options presents at least 2 alternative approaches, each with its pros and cons.

```markdown
## Strategic Recommendation
- Recommended action plan
- Success metrics
- Timeline and milestones
- Risk mitigation strategies

## Alternative Options
- At least 2 alternative approaches
- Pros/cons of each
```